**Memory stores and scheduled deployments: migration checks**

Memory stores and scheduled deployments both deserve a review when agents move to a self-hosted Claude Managed Agents server. Your workers do the syncing for memory stores, and you prepare them the way you would for memory stores in self-hosted sandboxes. Scheduled deployments have extra limits on what they can use, and their runs can be late or skipped.